**A teammate told me plan mode in Claude Code is completely read-only, so nothing in my project can change while Claude plans. Can I rely on that?**

No. Plan mode is the permission mode in which Claude researches first and proposes changes before beginning the work. It reads files, explores with shell commands, and writes up a plan. Edits made through Claude's file tools are usually blocked until you approve either the edit or the plan.

Shell commands are the gap: one that runs during planning can modify your files. Whether such a command is prompted, reviewed by the auto mode classifier, or run with neither depends on how your session is set up.